**Q: If I set `DO_NOT_TRACK`, the plugin analytics in Claude Code go quiet too, not just the CLI's own. True?**

True. Claude Code's built-in `telemetry` mod, which records analytics rows for built-in and official plugins, sends nothing wherever the CLI's own analytics are off. That covers these cases:

- `DISABLE_TELEMETRY`, `CLAUDE_CODE_DISABLE_NONESSENTIAL_TRAFFIC` or `DO_NOT_TRACK` is in effect.
- The session is a test run.
- The session uses a third-party provider (Bedrock, Vertex, Foundry and kin) that the host does not manage.
- The session is on a cloud gateway, as shown by the environment's switch or the managed policy's login pins.
- The deployment has its own OAuth URL.